**Writing error handling for Claude Sonnet 5.5. I was told to ignore everything under "Schema compilation" because it's for newer models. Everything?**

All but one item. The 429 error described under schema compilation in the structured outputs schema rules applies to all models, so your Claude Sonnet 5.5 client should be ready for it. The remainder of that compilation behavior describes only models later than Claude 5.5.

For Claude Sonnet 5.5 and other models numbered 5.5 or lower, work from this picture instead: the API compiles each schema into a grammar, the first use of a schema has extra latency, and the compiled grammar is cached automatically for 24 hours from its last use.